A history teacher has spent years marking passages in books and saving articles to read later, and she wonders whether Claude could reach all of that material when she prepares a unit. Her highlights live in Readwise and her saved documents live in Reader. The Readwise plugin in the Claude marketplace, listed at claude.com/marketplace/plugins/readwise, was made for this. Its tagline is "Save, read, search, and learn", and it gives Claude access to a user's full library of Readwise highlights and Reader documents. The listing page carries an "Add to Claude" link, which is where she starts. Once the plugin is added, both collections are within Claude's reach.